**Three version-dependent areas in Claude Code that change without an error**

Feature-flag defaults, model capability assumptions, and the default model and aliases are three areas of Claude Code that can change when developers upgrade. None of these changes produces an error, which matters in deployments that use an LLM gateway to forward requests to a model provider. Each has a setting that holds it constant: the version pin (`requiredMaximumVersion` or `DISABLE_UPDATES`) for flag defaults, gateway routing of Anthropic model IDs or `modelOverrides` for capabilities, and `ANTHROPIC_DEFAULT_MODEL` (v2.1.236 or later) plus the `ANTHROPIC_DEFAULT_*_MODEL` variables for models.